A fully compliant work laptop can still be rejected by Claude's Microsoft 365 connector. If the member connected through a browser profile that isn't signed in to their organization, the browser couldn't prove the device to Microsoft Entra, no device record was created, and the device counts as not compliant. Reconnecting on a policy-compliant device, using a browser signed in to the organization, resolves it. The block that members with work or school accounts see in this situation is AADSTS53000.